After reading about new Claude features, employees at a large insurer asked their workspace administrator why they could not find the tools for live charts or animated explainers. The reason is a default setting. For Enterprise organizations, Claude Dashboards and Claude Motion, both launched in beta on October 8, 2026, are off by default. The administrator can turn them on in Organization settings > Artifacts. Claude Docs, Slides, and Design follow a different schedule: Anthropic's October 8, 2026 announcement said they turn on by default on October 15, and that admins could turn them on earlier, from the day of the announcement. So Dashboards and Motion wait for the administrator's action, while Docs, Slides, and Design were set to arrive on their own a week later.